Exploring a codebase can flood a Claude Code session's main context, so a researcher subagent can do the exploring and bring back a report. Running the app and checking how it behaves is work for a verifier subagent. Removing needless complexity once the main agent is done falls to a code simplifier subagent. All three are examples of repeated jobs that suit a subagent, a helper with its own context window and tool limits.